**`ssh-keygen -lf` for verifying a Claude Desktop SSH host**

`ssh-keygen -lf` gives you a remote machine's own host key fingerprint, which you compare with the one that Claude Desktop or `ssh` shows for a new connection. On a Linux or macOS machine that you manage, run it at the machine's console or over a connection that you already trust:

```
ssh-keygen -lf /etc/ssh/ssh_host_ed25519_key.pub
```

If you were shown an ECDSA or RSA key, replace `ed25519` with `ecdsa` or `rsa`. For a machine that someone else manages, ask them for the fingerprint.